**`output_tokens_details` on `Usage`**

`output_tokens_details` splits billed output by category within `Usage`, the token statistics type of the Claude Agent SDK for TypeScript. It currently has one field, `thinking_tokens`, which counts output tokens generated as internal reasoning, thinking-block delimiters included. Use it for observability rather than billing: `output_tokens` remains the authoritative total, and `output_tokens - thinking_tokens` only approximates non-reasoning output. The field requires TypeScript SDK v0.3.228 or later, which bundles Claude Code v2.1.228.

```typescript
// Field of Usage
output_tokens_details: BetaOutputTokensDetails | null;
// BetaOutputTokensDetails currently carries: thinking_tokens: number
```